**Q: New to Linux here. How do I get sound working for a Zoom Meeting SDK app? Which audio system is it supposed to use?**

PulseAudio is the audio system used in the Meeting SDK Linux reference that ships with the partner-built Zoom plugin for Claude, found in anthropics/knowledge-work-plugins. What you install depends on your distribution. On Ubuntu 22/23 the audio step covers seven packages: the two PulseAudio packages plus five libasound and alsa packages.

```bash
apt-get install -y \
    libasound2 \
    libasound2-plugins \
    alsa \
    alsa-utils \
    alsa-oss \
    pulseaudio \
    pulseaudio-utils
```

CentOS 8/9 has a shorter list, with only pulseaudio and pulseaudio-utils:

```bash
sudo yum install -y pulseaudio pulseaudio-utils
```